**Adding `cache_control` to the browser toolset's entry**

Suppose a request made with the Anthropic Python SDK should carry `{"cache_control": {"type": "ephemeral"}}` on the `tools[]` entry that represents the browser. With `browser_toolset_20260801` you pass your driver object in `tools`, so extra fields for the entry are given to the driver's constructor, under the option named `tool_configs`. Omit that option and the entry goes out with none of these additional fields.

```py
with MyBrowser(backend, tool_configs={"cache_control": {"type": "ephemeral"}}) as browser:
    runner = Anthropic().beta.messages.tool_runner(
        model="claude-sonnet-5-6",
        max_tokens=1024,
        tools=[browser],
        messages=[{"role": "user", "content": "Open example.com and tell me the page heading."}],
    )
```